**`autoModeEnabled` and provider review requests**

`autoModeEnabled`, shown as **Allow Auto mode**, is the Claude Desktop setting that removes Auto mode from both tabs when it is turned off. It does not end safety review requests on an LLM gateway deployment. In Claude Desktop 19.28495.1 or later, a session in the Claude tab in **Manual** mode still asks the model provider behind the gateway for the review, even where `autoModeEnabled` is `false`. The setting that stops those Manual mode requests is a separate one, **Server-side Auto mode checks**.